**Finding the finished PDF and the agent that made it**

To read the finished result of the Claude Agent SDK's Python research demo, open `files/reports/`, where the final PDF reports with embedded visuals are saved. Producing them is the job of the one subagent whose tool list includes `Skill`, alongside `Write`, `Glob`, `Read` and `Bash`. That helper agent is the Report Writer of the Multi-Agent Research System, the `research-agent` demo in the `anthropics/claude-agent-sdk-demos` repository.